**Q: We got this far by staying close to users and trusting our gut. Does Anthropic's Founder's Playbook say that's still the way to grow at the Scale stage?**

No. "The Founder's Playbook: Building an AI-Native Startup," a guide from Anthropic, treats that approach as belonging to the earlier stages. In those stages, it says, founders could feel their way through growth by being close to users and adjusting course on data from tight feedback loops, plus founder instinct. The Scale stage means going from thousands of users to millions and from one market to many. The guide sets a different goal for it: systematic growth that is sustained by mature organizational operations.